**`needs-auth` and `failed` after an authorization challenge**

`needs-auth` and `failed` are the two statuses that the Claude Agent SDK can report for a configured Model Context Protocol (MCP) server when two conditions meet: the server returns an authorization challenge, and Claude Code has no token to send. MCP servers supply external tools to an agent. Neither status stops the agent run. The run continues, and the tools from the affected server are missing from it.